**When one Claude IP allowlist update adds some ranges and drops others, can it end up half applied? Also, the response order differs from what I sent.**

A partial save can't happen: an update through the beta IP allowlist Admin API stores every change in the request or stores nothing.

The ordering is expected as well. A successful `POST /v1/organizations/ip_allowlist` returns the new list sorted as text. Sending `["198.51.100.0/24", "203.0.113.0/24", "2001:db8::/48"]` yields:

```json
"ip_ranges": ["198.51.100.0/24", "2001:db8::/48", "203.0.113.0/24"]
```

The IPv6 range lands in the middle because of text ordering, so compare lists as sets when you verify a write. The response also carries a new `ip_ranges_version`, the string that identifies the updated list.